Deleting several Zoom Mail emails in one batch call is governed by a write scope, `email:write:batch_delete_msgs`, even though the action is a deletion. Its companion for batch changes is `email:write:batch_modify_msgs`. The same `write` pattern covers the TRASH folder: `email:write:trash_msg` sends an email in and `email:write:untrash_msg` brings it back out. Each has an `:admin` form, for instance `email:write:trash_msg:admin`. These four OAuth scopes are in the Messages table of `granular-scopes.md`, kept by the Zoom plugin in Anthropic's knowledge-work-plugins repository.